Your verdict service keeps failing, governed requests stop reaching it, and the Activity Feed shows one new entry followed by no per-request hook activities. Those are the signs that sustained webhook failures on the AI security server's side have tripped the Inference hooks circuit breaker. During the trip, enforcement is off and failure handling, the Claude Enterprise organization's setting for blocking or passing uninspected requests, applies to everything. The lone entry, written once per trip, is `inference_hooks_circuit_breaker_tripped`.